Four near-identical functions sit in the code of a veterinary clinic's discharge-notes agent: add a capability, list capabilities, add a revision, list revisions. The developer suspects that two functions taking a path argument would do the same job.

That works with the Claude Skills API, because its two collection paths follow one pattern: `POST` creates and `GET` lists. The first collection holds skills, and the second holds the versions of one skill.

```
POST /v1/skills                       CreateSkill
GET  /v1/skills                       ListSkills
POST /v1/skills/{skill_id}/versions   CreateVersion
GET  /v1/skills/{skill_id}/versions   ListVersions
```

A `create` helper sends `POST` and a `list` helper sends `GET`. Passing `/v1/skills` makes them work on skills, and passing `/v1/skills/{skill_id}/versions` makes them work on that skill's versions. Both helpers attach the API key and the `anthropic-version` header. No beta header is needed, since the Skills API is out of beta.